An engineering manager at an e-learning platform asks which Claude models account for the team's Claude Code token use. The developer maintaining the spreadsheet has one total per person and no way to split it.

The Claude Code Analytics API supplies that split in `model_breakdown`, an array on every record with one entry for each Claude model used. An entry has three parts: `model`, the model identifier; `tokens`, with `input`, `output`, `cache_read` and `cache_creation` counts; and `estimated_cost`, whose `amount` is in cents USD.

```json
"model_breakdown": [
  {
    "model": "claude-opus-5-6",
    "tokens": {
      "input": 100000,
      "output": 35000,
      "cache_read": 10000,
      "cache_creation": 5000
    },
    "estimated_cost": {"currency": "USD", "amount": 113}
  }
]
```

This example has a single entry, but import code should loop over the whole array. Grouping entries by `model` across all of a day's records gives per-model totals.